**Thread IDs in the Chat SDK × Claude Managed Agents quickstart**

The Chat SDK × Claude Managed Agents quickstart (`managed-agents/chat-sdk` in the GitHub repository anthropics/claude-quickstarts) puts a research analyst in a browser chat window built on Vercel's Chat SDK. It treats each browser conversation as a DM on a durable thread, whose ID has this format:

```
web:{userId}:{conversationId}
```

The `conversationId` half is not a separate identifier generated by the app. It is the ID of a Managed Agents session, used verbatim, so every message in that conversation lands in that session.